Two colleagues at a state human services agency have different backlogs. A caseworker supervisor has a desktop full of case files, vendor proposals to review and memos to draft. A software engineer down the hall maintains an aging system that the agency's services depend on. Both wonder whether one AI platform can help them.

Claude for Government, Anthropic's platform for federal and state agencies, covers both kinds of work. Claude works directly with files on the desktop, so agency staff like the supervisor can use skills, plugins and projects for memo creation, reviews of RFPs (requests for proposals), casework and other tasks. For the engineer there is Claude Code, with which public sector teams can build and modernize the software systems that underpin public services.